The strategic-value bar that an invention has to clear is not fixed in Anthropic's ip-legal plugin; it depends on why the company files patents. A company may file to build a portfolio for assertion (offensive), file to protect its freedom to operate (defensive), follow a hybrid strategy, or pursue licensing revenue. These four categories appear in the invention-intake skill of the claude-for-legal repository, which reads the patent filing strategy from the company's practice profile before screening a disclosure.